How much a fallback credit is worth depends on the fallback model, meaning the model that serves the retry of a refused request. In this Claude Platform beta, the amount is measured on the prompt as that model counts it. An upper limit applies: the amount never exceeds what the refused request read from its own cache. Redeeming the credit token does not guarantee a discount either, since the amount can be zero, for instance when the fallback model's cache already holds the prompt.